`tool_set_changed` (kind `tools_changed`) is the pattern word for a preserved-thinking prefix break on the Claude API in which a tool was added to or removed from `tools` after the first request. The prefix check compares the conversation before a replayed `thinking` block with what the block's `signature` recorded, so a different tool list fails it. Common triggers are a plugin or MCP server that connected late, a provider that disconnected, or a permission that changed. Declaring the full tool set at the start of the conversation avoids the break.